**A long system prompt without flag quoting**

Multiline text belongs on stdin when you use the Claude API's `ant` CLI, and the body should reach the CLI with no shell variables substituted into it. Both needs are met by writing the agent (agents are in beta) as inline YAML between a delimiter in single quotes and its closing line:

```bash
ant beta:agents create <<'YAML'
name: Research Agent
model: claude-opus-5-6
system: |
  You are a research assistant.
  Cite sources for every claim.
tools:
  - type: agent_toolset_20260401
YAML
```

This construct is a heredoc, and the quotes in `<<'YAML'` are what disable expansion.